The finance administrator at a regional furniture retailer gets a message from the web team: they plan to generate product descriptions with the Claude API and need someone to sort out how the company will pay for it. He has never touched the project and starts drafting an email to ask who handles payment and where.

He can skip the search, because billing for the Claude API is set up in the Claude Console. The Console account is what an organization creates in order to build with the API, so the retailer's payment setup lives alongside the web team's work. The Console is also where users are added to the team, so the retailer can add him as a user. He should note for his records that access to the Claude API is subject to Anthropic's Commercial Terms of Service.